No swap leg in TRES Finance is supposed to be repriced until the user has explicitly approved the change. Once that confirmation is given, and not earlier, Claude reads the prepared variables in `reprice_mutations.json` and runs the `setManualFiatValue` GraphQL mutation for every inflow subtransaction in the plan. This ban on unconfirmed mutations is written into Step 6 of the tres-asc845-swap-reprice-skill, the TRES Finance skill for Claude Code that applies ASC 845 equal-value exchange to swaps so that clearing accounts net to zero.